# Tutorial: modeling a conference talk for Claude structured outputs in Java

The goal is a typed reply from the Claude API, using the Java SDK's ability to turn a class into the JSON schema for structured outputs. Declare each class as top-level or `static` nested.

**1. Pick the JSON shape.** The speaker should appear as an object inside the talk, which calls for composition: `Talk` holds a field of type `Speaker`. Writing `Talk extends Speaker` would flatten everything into one object, with `name` beside `title`.

**2. Choose the members.** All `public` fields and getters enter the schema automatically, and non-`public` ones stay out unless they carry `@JsonProperty`. The room is assigned later by application code, so `@JsonIgnore` excludes it.

**3. Explain the fields.** Jackson's description annotations live in `com.fasterxml.jackson.annotation`. One goes on the class, and the other on a field or getter.

```java
import com.fasterxml.jackson.annotation.JsonClassDescription;
import com.fasterxml.jackson.annotation.JsonIgnore;
import com.fasterxml.jackson.annotation.JsonPropertyDescription;

static class Speaker {
    public String name;
}

@JsonClassDescription("A single session on the conference program")
static class Talk {
    public String title;
    public Speaker speaker;

    @JsonPropertyDescription("The track name, or 'none' if no track is given.")
    public String track;

    @JsonIgnore
    public String room;
}
```

**4. Plan for missing values.** A schema derived from a Java class marks all of its properties as required, and `@JsonProperty(required = false)` changes nothing because the SDK ignores the `false`. That is why `track` describes a fallback value. The Claude PHP SDK behaves differently, treating a nullable `?type` property as optional.

**5. Build the request.**

```java
StructuredMessageCreateParams<Talk> params = MessageCreateParams.builder()
    .model(Model.CLAUDE_OPUS_5_6)
    .maxTokens(2048)
    .outputConfig(Talk.class)
    .addUserMessage("Invent a talk for a software conference.")
    .build();
```